Claude Slides is the named kind of Claude artifact for presentations. It suits a deck that is built from the conversation a person has with Claude. Once the deck exists, it can be edited slide by slide and presented from inside Claude. To get one, a person can specify Claude Slides in the request, or describe the presentation work and have Claude choose the fitting kind of artifact.